The `docx` npm package, which Anthropic's docx skill uses to build new Word documents, is described in the skill as preinstalled. Claude is therefore told not to run `npm install` first. It should write the script and load the library directly with `require('docx')`. Installation is a fallback, reserved for the case in which that require fails:

```bash
npm install docx
```